Nadia is a data analyst automating a question-and-answer session about quarterly sales in Python. Twice she has recorded Claude's answer under the wrong speaker when adding it to her running history, because she types out each entry manually. She would like the speaker label fixed in one spot.

Two short helper functions do that for an Anthropic API message history. Each builds a dictionary tagged with a role and appends it to the list passed in:

```python
def add_user_message(messages, text):
    user_message = {"role": "user", "content": text}
    messages.append(user_message)

def add_assistant_message(messages, text):
    assistant_message = {"role": "assistant", "content": text}
    messages.append(assistant_message)
```

Nadia calls the first for her own questions and the second for Claude's replies. Neither function contacts Claude. They only grow the list, which she must still send in full with every request, since the Anthropic API stores no conversation history.